Anthropic Human Review has four dependent features to check before it is disabled in a Claude Platform workspace. The setting governs whether approved Anthropic reviewers may look at the findings of automated safety monitoring. With it off, App Attest doesn't work, and Claude Managed Agents dreams stop. Claude Managed Agents sessions can stop too, both new ones and those that already exist. The Batch API becomes unavailable in that workspace if the organization has a Legacy Zero Data Retention (ZDR) arrangement.